Nine models on the Claude API can keep thinking valid in turns that follow a compaction block, the API-written summary of older messages. Grouped by family, they are Claude Fable 5.2 and 5.1, Claude Mythos 5.2 and 5.1, Claude Opus 5.6 and 5.5, Claude Sonnet 5.6 and 5.5, and Claude Haiku 5.5. Developers reach this beta through the Messages API, and it's known as compaction with preserved thinking.